**`claude --resume <session-id> --bg`**

```bash
claude --resume <session-id> --bg
```

This command resumes a Claude Code conversation as a background session, one that runs without a terminal attached. Version 2.1.257 changed it to continue the session under its own ID, or else to start a copy under a new ID and print a `note:` line explaining why. With `--bg`, the forms `--continue`, a bare `--resume`, and `--resume` with a name or path start a copy and print the same note. Before v2.1.257, `--resume` with `--bg` always made a copy under a new ID and said nothing. Agent view, which lists background sessions, is in research preview.